**Symbolic links in Claude Code's file-based managed policy**

A symbolic link can stand in for any of Claude Code's file-based managed policy files, such as `managed-settings.json` or `managed-mcp.json`, and Claude Code reads the file that the link leads to. The policy applies even if the target is outside the system directory (for example `/etc/claude-code/` on Linux and WSL), or if Claude Code can't confirm that it stays inside. In those two cases, `/status` and `claude doctor` show a warning that names the file. Pointing the link at a target inside the system directory clears it.